**Message order on an MCP `events/stream`**

`events/stream`, the push method of the MCP Events extension (SEP-3415, Final, created 2026-10-05), follows the conventions of the core `subscriptions/listen` stream. The confirmation `notifications/events/active` comes first and carries `cursor`, `truncated` and `heartbeatMs`. Events follow as `notifications/events/event`. Every notification has the subscription ID in `_meta`, and an empty result, `StreamEventsResult`, closes the stream gracefully.

```json
{"jsonrpc":"2.0","method":"notifications/events/active","params":{"cursor":"historyId_99840","truncated":false,"heartbeatMs":15000,"_meta":{"io.modelcontextprotocol/subscriptionId":1}}}
```